**Detecting that a Managed Agents workflow thread has finished**

A client monitoring a workflow run in Claude Managed Agents (beta), where the server runs a program the primary agent wrote, can learn that a run thread finished but can't read from events what it handed back. The value returned to the workflow isn't recorded in any event. Completion itself is observable, and the place to watch is the primary thread's stream, the session-level one. Mark the thread as done when its `session.thread_status_terminated` event shows up there.